Before an activity can be logged against a person in Salesforce, the right record has to be found, because its `Id` is what goes into the activity's `WhoId`. The search runs on `Email`, and capitalization makes no difference since Salesforce email matching ignores case. Should the result be ambiguous, the owner sees `FirstName`, `LastName` and `Account.Name` to help resolve it. This is how Anthropic's small-business plugin defines contact reads for its `crm-autopilot` skill.